`/oauth/authorize` is the install page of the Linear × Claude Managed Agents bridge, a quickstart in `anthropics/claude-quickstarts`. After starting the server with `bun run dev`, visit `<url>/oauth/authorize` (`<url>` being the bridge's public URL) and approve. The result is "Agent installed.", and the server logs:

```
[oauth] installed in "<name>" (<org-id>)
```

That Linear workspace now owns the bridge. Putting the logged ID in `LINEAR_ALLOWED_ORG_IDS` pins it. The last step is to @mention the agent in an issue.